# How to read a profile's Enterprise Frontier Safeguards standing

Enterprise Frontier Safeguards is a program under which Anthropic approves the entity behind a user profile and may approve any of the program's features. A user profile is the record of an end customer in the beta User Profiles API on platform.claude.com. The profile's standing in the program is given by the `BetaUserProfileEfsProgram` object, which has these fields:

```
features: map[BetaUserProfileEfsFeature]
status: BetaUserProfileProgramStatus
```

**Step 1: read `status`.** This field reports Anthropic's decision on the entity. A value of `pending` means the decision is still awaited. A value of `active` means Anthropic has approved the entity for the program. A value of `rejected` covers two cases: Anthropic declined, or Anthropic removed the entity from the program.

**Step 2: go on to `features`.** An `active` status does not mean that any one feature is approved. Look up the feature you need by its key:

- `data_retention_exemption` is the use of models that normally require data retention, without the data being retained.
- `cmek` is customer-managed encryption keys.
- `storage` is customer-owned storage.

**Step 3: read the feature, since the key alone settles nothing.** Each feature that your organization may read has a key whether or not it is approved, so a key's presence is no sign of approval. The absence of a key is equally inconclusive, because it does not mean the feature is inactive.

**Step 4: skip unfamiliar keys.** Anthropic may add features to the program, and a key you do not recognize should be ignored.